On a whiteboard at a sports-analytics company, an engineer adds up the caps given to three Claude API projects: match recaps, scouting notes, and a fan Q&A bot. The total comes out larger than what the whole company is allowed, and he wonders whether the setup is invalid or whether it quietly bought extra capacity.

Both guesses are wrong. Each project lives in a workspace, a subdivision of an organization on Claude Platform with its own optional spend and rate limits. The limits of separate workspaces may sum to more than the organization's limits. The organization-wide limits are enforced in every case.

On match day, when all three projects are busy together, their combined usage is still bound by the organization's limits, even if no single workspace has reached its own cap. To leave room for the fan bot, he can lower the limits of the other two workspaces.